**Q: When does `makeNWSRequest` in the Go MCP weather server fail? Specifically, if the weather API answers with something other than success, do I see why?**

A: You do. `makeNWSRequest` is the helper that fetches National Weather Service data in the Model Context Protocol (MCP) tutorial's Go server, and it returns an error in four cases. Three of them wrap the underlying cause with `%w`: creating the request fails, sending it fails, or decoding the JSON fails. The fourth is a status other than `http.StatusOK`, where the error includes both the status code and the response body:

```go
if resp.StatusCode != http.StatusOK {
	body, _ := io.ReadAll(resp.Body)
	return nil, fmt.Errorf("HTTP error %d: %s", resp.StatusCode, string(body))
}
```

In all four cases the result pointer is `nil`.